**Q: So my shopping agent test needs a cart that already has something in it. I was going to script a couple of chat messages first to build that up. How does commerce-evals want this done?**

Put the cart in the case's `state` field. The commerce-evals skill in the commerce-builder plugin (anthropics/commerce-agents) places preconditions in injected state, which the runner loads into the session state and the memory store before the turn:

```json
"state": {"seen_products": ["..."], "cart": [...], "memory": [...], "staged_changes": [...]}
```

Those keys cover the products already seen, the cart, the memory facts, and the staged queue. `turns` is then one message, unless the behavior under test is carrying state across turns. Earlier turns are for state the behavior itself carries, and for nothing else.